**Two high-value secrets in an MCP tunnel deployment**

Your tunnel token and your TLS private keys are the secrets to treat as high-value when you run MCP tunnels on Claude Platform (research preview). A tunnel links a workspace to private Model Context Protocol (MCP) servers through a proxy in your network, and that proxy terminates inner TLS, the encryption layer from Anthropic's back end. An attacker holding the tunnel token **and** one of the TLS private keys could impersonate the proxy and read MCP request payloads. Securing both is your organization's responsibility.